Commit Commands, a git plugin in the Claude marketplace, analyzes both staged and unstaged changes automatically. Its commit message generation draws on the repository's recent commit history, and the plugin's listing says the messages it writes match the repository's existing style conventions.